`GET /v1/organizations/plugins` reveals a deletion only by omission: the Claude Enterprise Plugins API does not report deletions, and a deleted plugin is absent from the next list. The Compliance API Activity Feed does not fill the gap completely. No per-plugin event is emitted for a plugin removed by a Git synchronization, by deleting its marketplace (which records one `marketplace_deleted` event), or by deleting a member's account or the organization. Re-list the full inventory periodically to catch removals.